Setting the summarize-at point to 99,000 tokens looked safe to a developer whose contract-comparison tool uploads a long clause set with each turn, since Claude Haiku 5.5 bills prompts over 100,000 tokens at long context prices.

That margin is too thin. Compaction at a token threshold on the Messages API does not cap the prompt at the trigger. It runs on the first request that has already reached the trigger, and the summary is written from that request's prompt. In Anthropic's October 21, 2026 test on Claude Haiku 5.5, with 10,000 tokens in every user turn, the summary's input was the triggering prompt plus 44 tokens, together up to 7,269 tokens over the trigger.

Leave room for the size of an incoming turn. In the same test, a trigger of 90,000 tokens held the largest prompt to 97,269 tokens.